Launch day for a shipyard's parts-lookup tool needs a calendar invite, and the developer is unsure whom to include. Last time, she sat alone with cluster access and couldn't finish.

Connecting and testing a Claude Enterprise MCP tunnel involves three roles:

- **The engineer** runs `kubectl` and reads the Kubernetes logs, first from `tunnel-client` and later from `mcp-proxy`.
- **An Owner** (Owner or Primary Owner) opens **Organization settings > Connectors** in claude.ai and adds the custom connector for the MCP server.
- **A member of the organization** finds that connector in their connector settings, clicks **Connect** to sign in, and asks Claude to use one of its tools.

Having the member and the engineer on the same call helps, because the engineer's log command must run within 2 minutes of the tool call.